# Review comments on a team runbook for Claude Code

A teammate drafted these four runbook lines for a group that uses Claude Code in VS Code and a self-hosted environment:

```text
1. "Settings file is empty": write {} to the file immediately.
2. "Cloud sessions are unavailable": reload the VS Code window.
3. "A message is still queued" on rewind: keep retrying the rewind.
4. "The runner can't read": check SSH config.
```

**Line 1 skips a step.** The full VS Code message is `Settings file is empty, and another program may still be writing it: <path>`. The first action is to try again in a minute. Only when the message repeats should the file receive this content:

```json
{}
```

**Line 2 misses the stated cause.** The message reads `Cloud sessions are unavailable while CLAUDE_CODE_DISABLE_NONESSENTIAL_TRAFFIC is set`, and VS Code shows it when that variable is set. Change the advice to opening cloud sessions at claude.ai/code.

**Line 3 needs a different action and a second wording.** When a code rewind in VS Code produces `A message is still queued` or `A /clear is still queued`, the user should stop Claude and then follow the rest of the message.

**Line 4 points to the wrong topic.** In a self-hosted environment, `The runner can't read` belongs with `The runner doesn't allow a setting in`. Send readers of either message to repository-committed permission rules and the `--confine-repo-settings` flag.